If a skill folder, command file or workflow command stopped loading in Claude Code 2.1.282, its namespace may have been the cause, since that release refused such items under two names. Plugins bearing either name continued to load, yielding any name tie to skills that had been synced. The two namespaces were `anthropic-skills` and `claude-ai`. Items named `claude-ai` load once more from version 2.1.283, which lifted that name's reservation.